An architecture firm's tooling developer already has an agent that checks floor-plan exports. Now she wants its commands to run on the office render server, and she doesn't know how to tell Claude Platform that such a destination exists.

In Claude Managed Agents (beta), she creates a self-hosted environment, a work queue that a worker process on her server will serve. There are two routes. In the Claude Console, she opens the Environments page (`platform.claude.com/environments`), clicks **Create environment**, and chooses **Self-hosted** under **Hosting**. Or she uses the API through the Python SDK:

```python
import anthropic

client = anthropic.Anthropic()

environment = client.beta.environments.create(
    name="self-hosted", config={"type": "self_hosted"}
)
print(environment.id)
```

The returned `id` is what sessions target and what the worker needs. Either way, on the Claude API the worker's environment key must then be generated in the Console.